Survey answers keyed by question name are hard to describe in advance when every survey asks something different. If a field like that returns from the Claude API as `{}`, redefine it as an array. A field whose keys are predictable, such as a street and a city, gets the other treatment: name each key in the schema. Both changes address the empty-object symptom in Claude structured outputs.